**Ending a script in a cloud environment**

When the agent ends an async-tools script in a Claude Managed Agents cloud environment (beta), the server also ends the script's running command and the background processes that the command started. The command can't clean up, so it can leave locks or partly written files. The same occurs when the server ends a script at the memory limit, which caps the memory that a thread's open scripts use together.